**I went looking for Claude Opus 4.8 among the EFS models for Google Cloud (Google managed) and couldn't find it. Is Opus unavailable for our customers on Google Cloud?**

It's available through the other offering. Claude Models on Google Cloud (Google managed) lists only Claude Fable 5.2, 5.1 and 5 for Enterprise Frontier Safeguards (EFS) on customer traffic. For a supported Opus, Sonnet or Haiku model, use Claude Models on Google Cloud (Anthropic managed), where Opus 4.8 is on the list along with models such as Claude Sonnet 5 and Claude Haiku 5.5. Support there is in beta on the Messages API.

EFS keeps eligible customers' safety data in a bucket held by you or them, and offering it requires Anthropic's approval of your company.